**Stopping one helper without stopping the whole team**

A market research tool runs several agents at once: a main one and helpers that each study a competitor. A user clicks "stop" next to a single helper, and the developer is surprised to see all work halt.

In Claude Managed Agents, a multiagent session has a primary thread plus other threads. A `user.interrupt` event sent without `session_thread_id` interrupts every non-archived thread, the primary included. It is not limited to the primary thread. This TypeScript call is therefore a stop-everything command:

```ts
await client.beta.sessions.events.send(sessionId, {
  events: [{ type: 'user.interrupt' }],
});
```

That form suits a global cancel button. For the per-helper button, the developer passes `session_thread_id` with the interrupt, identifying the thread to halt, and only that thread is stopped.